`client.beta.agents.create()` in the TypeScript SDK takes one object describing a Claude Managed Agents agent, and that object's `skills` property lists the skills to attach. A skill is a reusable resource that supplies domain expertise on demand. The awaited call below attaches Anthropic's pre-built `xlsx` skill and a custom skill identified by its Skills API ID:

```ts
const agent = await client.beta.agents.create(
  {
    name: "Financial Agent",
    model: "claude-opus-5-6",
    system: "You are a financial analysis agent.",
    skills: [
      { type: "anthropic", skill_id: "xlsx" },
      { type: "custom", skill_id: "skill_abc123", version: "latest" },
    ],
  }
);
```